**Q: None of my sales or marketing tools are connected. If I just upload exports, I get a cut-down growth-pulse, right?**

No. The growth-pulse skill in Anthropic's Small Business plugin calls uploaded files "a first-class mode, not a degraded one," because many small-business owners have no clean connector on the growth side. Each input covers a view:

- A CRM deal export gives funnel conversion.
- A monthly sales report gives channel and product performance.
- A campaign performance CSV from Ads Manager gives campaign return.
- Pasted recent reviews give sentiment.

Claude is told to read the header row, map the columns and build the identical brief. If a needed column is absent, it is to say so ("there's no source column, so I can't break leads out by channel") rather than quietly drop the view.